**Q: Finance wants a forecast for switching from Claude Haiku 4.5 to Claude Haiku 5.5. Can I reuse last quarter's token counts, since our prompts aren't changing?**

Those counts will run low. Claude Haiku 5.5 uses the same newer tokenizer as Claude 4.7 and later models. The tokenizer is what turns text into tokens, and with this one the same text counts as approximately 30 percent more tokens than on Claude Haiku 4.5. The exact increase depends on the content, so treat 30 percent as a rough guide only.

Recount your real prompts for Claude Haiku 5.5, then revisit your cost estimates and your `max_tokens` values. The shape of requests and responses doesn't depend on the tokenizer, but anything you measure or budget in tokens changes.